**Q: The data my users ask about changes after any model is trained. Can Claude's answers reflect the latest values?**

Yes, through tool use. This is the arrangement where Claude requests outside data and your application fetches and returns it. One of its main benefits is real-time information: Claude gets access to current data that was not available during its training. The other side of that benefit is dynamic responses, meaning that Claude's answers rest on the most up-to-date information available. Without tools, Claude is limited to its training data and cannot see real-time values.